Omar maintains an open-source parser and likes Claude Code to review large changes at its most thorough setting. He noticed that lighter reviews ran in a background agent while the thorough ones did not, so he got into the habit of opening a second terminal just for them.

The second terminal is no longer needed for that reason. Claude Code 2.1.232 (August 13, 2026) made `/code-review` at high, xhigh and max effort run in a background agent, like the other effort levels already did. Omar can run `/code-review` at any of those three levels from his main session and the review goes to a background agent. Running `claude --version` tells him whether his installation has reached 2.1.232.